Missing monitor events in a Claude Code mod can be explained by a user interruption. In v2.1.304 or later, once the user has stopped a turn, anything raised by a monitor that the mod started is discarded until the user sends input again, even though the monitor is still alive. Unlike a dropped `$.prompt.submit` prompt, which a mod can resubmit from a `turn.complete` hook, these events have no remedy on the mod's side.